**root-cause-capa, Step 1: the evidence window**

The root-cause-capa skill, part of Anthropic's Claude for Manufacturing plugin, investigates why a nonconformance happened. Its workflow opens with Step 1, which aligns sensor, inspection, production and maintenance data onto one zone-aware timeline around the event. The skill describes this step as "most of the work and the highest-risk step in the skill." The risk comes from how plant systems keep time: some record in plant local time, some record in UTC, and some are zone-naive, meaning their timestamps carry no time zone at all.